Two dependencies go into a new PHP project that will call Claude Managed Agents: Anthropic's SDK and Guzzle. Composer adds them together, so the install line lists a pair of packages and not the SDK alone. Guzzle's package is `guzzlehttp/guzzle`, and the SDK, which supplies the `Anthropic\Client` class and beta methods such as `$client->beta->agents->create`, is published as `anthropic-ai/sdk`.

```bash
composer require "anthropic-ai/sdk" "guzzlehttp/guzzle"
```